**I've wired up plenty of OAuth flows, and for Zoom I'm assuming authorization and the token swap happen at two different URLs. Correct?**

Yes. The Team Chat OAuth troubleshooting guide in the partner-built Zoom plugin, part of Anthropic's knowledge-work-plugins repository, lists two endpoints and tells you to keep the split between them correct:

```
authorize:       https://zoom.us/oauth/authorize
token exchange:  https://zoom.us/oauth/token
```

Authorization goes to the first URL, and the exchange that yields a token goes to the second. The guide raises this point as part of its advice on "Invalid redirect" and redirect mismatch errors, so if you hit one of those while working with the Zoom Team Chat API, confirm that each step is calling its own endpoint.